Choosing Python 3.13, 3.12 or 3.10 in a `cloud` environment of Claude Managed Agents (beta) means giving up the pre-installed common libraries, because the Anthropic-managed sandbox adds them to one interpreter only. An agent that wants to chart some numbers or assemble a slide deck without installing anything should stay on `python3`, version 3.11. There it finds Matplotlib, pandas and NumPy for data, and pypdf, python-pptx, python-docx and openpyxl for documents.